Claude for Microsoft 365, the Office add-in for Excel, Word, and PowerPoint that is in early access in Claude for Government, signs users in to their Claude for Government accounts. For that reason each user needs two things before the add-in is deployed: a routing rule that covers them, and a seat tier with at least one model enabled. The agency's Claude for Government administrators handle both.